`disableDesktopLocalSessions` is the managed setting that removes on-device Code sessions from the Claude desktop app (Claude Desktop v1.37937.0 or later) so that developers work on remote machines over SSH. Deploy it together with two other settings. `sshConfigs` gives users a working SSH connection, and `sshHostAllowlist` limits which hosts they can reach.